**Start a thread session for every top-level message**

**Start a thread session for every top-level message** is an option of **How Claude participates**, the Claude Tag setting that controls when Claude replies in a Slack channel. With it selected, Claude starts a working session, a session that handles a task in its own thread, under a workspace member's new top-level message. This happens whether the message tags Claude or not. Despite the option's name, some messages don't start a session.